A crossword publisher runs its own tool-calling loop on the Claude Messages API to check clues against word lists. The developer would like Claude to know roughly how much room it has, so that it spreads its work sensibly across the grid. His manager assumes the same setting will also guarantee a maximum bill.

The Messages API `task_budget` meets the first need only. It is advisory and denominated in tokens, and the model uses it to pace itself within one agentic loop. The platform does not enforce it as a spending cap.

A hard limit on money is a different feature: the session budget in Claude Managed Agents. That cap is dollar-denominated, platform-enforced and applies to one session, with its amount given in cents as a string (`"500"` is $5). The developer uses `task_budget` for pacing and tells the manager that it promises no ceiling on spend.